Setting `max_tokens: 0` produces a request that returns no output but still refreshes a 5-minute prompt cache entry. On October 20, 2026, Anthropic sent one 4 minutes after caching a 10,000-token system prompt, three times each on Claude Fable 5.1, Claude Opus 5.5, Claude Sonnet 5.5, and Claude Haiku 5.5. It read the whole entry and wrote nothing. A follow-up request 8 minutes after the original write still read the whole entry. When the refresh was skipped, that follow-up read nothing and rewrote the prefix in all 12 trials.